To tell whether a Claude API call falls under the terms "ZDR eligible, restrictions on Covered Models, not HIPAA eligible" for streamed status lines, look at its path and its display value. ZDR here means zero data retention. The terms attach when the path is `/v1/messages` and the `thinking` field looks like this Python SDK example:

```python
thinking={"type": "adaptive", "display": "titles"}
```

That combination, streamed and sent with the beta header `thinking-display-titles-2026-12-01`, is a request for thinking titles.